**Which credentials should a fallback credit retry use?**

*New to Claude Platform. We keep several sets of credentials, and my retry helper grabs whichever is loaded.*

Make the helper reuse what the refused request used. Fallback credit (beta, header `fallback-credit-2026-07-01`) gives you a token with a refusal so that a retry on another model avoids paying to cache the conversation twice. Two ownership checks apply, and both fail with a 400 `invalid_request_error`:

- `does not belong to this workspace`: send the retry from the workspace that received the refusal.
- `does not belong to this organization`: send the retry with the same credentials as the refused request.

Both messages begin with `fallback_credit_token:`. On Amazon Bedrock and Claude Models on Google Cloud (Google managed), workspaces don't exist, and the token follows your caller identity.